**Trimming old turns in an oral-history archive**

Archivists spend hours asking Claude about interview transcripts in a single conversation. To keep sessions from outgrowing the available room, the developer wrote a trimmer that measures only the visible questions and answers. Thinking is enabled on these Claude API requests, and the trimmer ignores it.

The room in question is the context window, and thinking counts against it under documented rules. A second factor depends on the model: each one has its own behavior for which earlier thinking blocks it keeps, meaning the blocks that thinking produced in previous responses.

An accurate trimmer needs both inputs. The developer looks up how thinking is counted against the context window, then looks up which earlier thinking blocks the archive's specific model keeps, and builds the measurement from those. A later switch to another model means repeating the second lookup.